**A colleague told me the SignWell plugin for Claude has about a dozen tools, all of them for documents. Is that right?**

The count is close, but the tools are not all for documents. The SignWell Model Context Protocol (MCP) server in the Claude marketplace on claude.com lists 14 tools, and their name prefixes sort them into three groups. Six begin with `document_`, for example `document_create` and `document_get`. Another six begin with `template_`, for example `template_create` and `template_delete`. The remaining two begin with `file_`: `file_store` and `file_validate_text_tags`. Document and template tools appear in equal numbers, which fits the listing's description of a server for SignWell's e-signature workflows across both documents and templates.